When a federation rule was created, updated or archived, and by which actor, appears as three pairs of fields: `created_at` with `created_by_actor_id`, `updated_at` with `updated_by_actor_id`, and `archived_at` with `archived_by_actor_id`. Workspace information sits in `applies_to_all_workspaces`, `workspace_id` and the `workspace_ids` array. All nine are in the sample response of the Claude API's List Federation Rules call, `GET /v1/organizations/federation_rules`, which returns archived rules only with `include_archived=true`.